**Static analysis passed on my PHP migration. Can I trust it for message building?**

*We moved to the Claude PHP SDK for API version `2026-10-21`, and I'd like to ship.*

Search for positional calls to `MessageParam::with()` and `BetaMessageParam::with()` first. Both methods remain and return the class that goes with `role`, but `role` is now the first parameter. A call in the old `content`, `role` order throws `UnhandledMatchError` at runtime, and PHPStan does not warn about it. You get a `TypeError` instead if `content` is a list or `role` is an enum case. Calls with named arguments need no change. For positional ones, swap the two arguments or use the role's class:

```php
// Before
MessageParam::with('Hello, Claude', 'user');

// After
UserMessageParam::with('Hello, Claude');
```